An engineer at a bike-share company is sketching how a fleet-maintenance agent will run on the company's own machines, with a fresh container for each session. She has drawn up a small service that mints a temporary token per container so that the process inside can call Anthropic.

Self-hosted sandboxes in Claude Managed Agents (beta, header `managed-agents-2026-04-01`) already provide such a credential. Sessions are claimed from the environment's work queue as work items, and each claimed item can carry a `secret` field, spelled `Secret` in C# and Go. Anthropic issues that value for one particular session. If the item carries it, the worker (the process that runs the session's tool calls) uses it to authenticate. Mounting memory stores depends on the same secret, so a container that needs them must receive it. Her design task shrinks to delivering `secret` from the claimed item to that session's worker.